**`instructions` as applied: defaults, workspace, channel**

`instructions`, the Claude Tag setting for standing guidance, doesn't follow a nearest-level-wins rule. The Claude Tag API (Claude Enterprise only, beta) joins the text of every level, broadest first, with a blank line in between. Three short texts combine like this:

```text
Be concise.

Use metric units.

Summarize long threads.
```

The first comes from the organization's Slack defaults, the second from the workspace and the third from the channel. If no level has any text, the value is `null`.